**After a tenant-wide revoke in Entra, could anyone still have the old access through Claude's Microsoft 365 connector?**

Yes, one group can. Tenant-wide permission changes for Claude's Microsoft 365 connector apply to everyone in your organization except people who had permissions granted to them individually. Permissions granted to a single user stay in place after a tenant-wide revoke.

You can find these individual grants on the app's User consent tab in Microsoft Entra. Removing them takes Microsoft Graph or PowerShell. If you restrict a capability such as reading email or Teams chats, check that tab afterwards for users whose own grants still cover it.